**Q: How do I set up authentication for the Claude Office add-ins on a third-party platform? Environment variables like Claude Code?**

Environment variables, a settings file, and helper scripts are how Claude Code configures gateway authentication. The add-ins for Excel, PowerPoint, Word, and Outlook work differently, and the method depends on the connection path:

- **LLM gateway:** manual entry in the add-in UI.
- **Amazon Bedrock, keyless Microsoft Foundry, and Entra gateways managed from the Enterprise Admin Console:** Microsoft Entra ID.
- **Google Cloud Vertex AI:** Google OAuth.
- **Microsoft Foundry with a key:** an Azure API key.

Foundry appears twice because the add-in can authenticate to a Foundry resource either with each user's Entra ID token (keyless) or with the resource API key.